I'm new to Claude Managed Agents on Amazon Bedrock. I have a session ID, so how do I talk to the session and see what it's doing?

You work with the session's events, and the beta API has three endpoints for them:

```
GET  /anthropic/v1/sessions/{session_id}/events
POST /anthropic/v1/sessions/{session_id}/events
GET  /anthropic/v1/sessions/{session_id}/events/stream
```

The first is List Events, which lists the session's events. The second is Send Events, which sends events to the session. The third is Stream Events, which streams them. Listing and sending share one path and differ only in the HTTP method, while streaming uses GET with `/stream` added after `/events`. Replace `{session_id}` with your session's ID in each path.